**What do I gain on the audit side by running the agent's tools on my own hosts, and what don't I gain?**

You gain control of where tools execute. With a self-hosted sandbox in Claude Managed Agents (beta), tools run on hosts that you configure, log, and audit, which puts them under your organization's own compliance and audit controls. A bash command issued by the agent runs on a machine whose logging you set up.

You don't gain different terms for the service itself. The compliance coverage of Managed Agents is the same for a self-hosted sandbox and for an Anthropic-run cloud environment, and so is the length of time it keeps conversation history. Conversation history and tool results go to the Managed Agents service with either option.